Clear warning language in consent dialogs, recommended extra security layers such as sandboxing and signatures, and continuing security research with community awareness all serve one purpose in the Model Context Protocol (MCP). They address what a consent dialog leaves open during one-click local server installation: users approving malicious commands, obfuscated commands, and clients implementing the controls incorrectly. This set of risk mitigations comes from SEP-1024, created 2025-07-22. Its Final status means that it shows the design as accepted and excludes later changes to the protocol.